**AWS SigV4 signing for Send Events**

AWS SigV4 signing authenticates Anthropic's curl example of Send Events, the beta Claude Managed Agents endpoint, on Claude Platform on AWS. No Anthropic API key appears in that call. The `--aws-sigv4` option names the region and `aws-external-anthropic`, `--user` passes the access key ID and secret access key, and a header carries the session token.

```bash
--aws-sigv4 "aws:amz:$AWS_REGION:aws-external-anthropic" \
--user "$AWS_ACCESS_KEY_ID:$AWS_SECRET_ACCESS_KEY" \
-H "x-amz-security-token: $AWS_SESSION_TOKEN"
```